**Someone left an RBAC group at lunchtime. Does filtering artifact stats by that group still count them? And do I need the prefixed id?**

They still match for that day. The `rbac_group_id` filter on the Claude API's beta Get Artifact Activity endpoint (`GET /v1/organizations/analytics/artifacts`) uses time-of-usage attribution: it matches users who held the group at any point during each covered UTC day. Current membership is not the test, so a midday departure keeps that person in the results for that date.

The prefix is optional. You can pass the tagged id (`rbac_group_...`), which is the form emitted in responses and by the spend-limits API, or you can pass the bare group UUID. Either one goes into `filter[]=rbac_group_id:{id}`.